Strict regional data residency requirements, or a need to have data processed exclusively within AWS's infrastructure, point toward one of the two ways AWS customers can build on Claude models. Anthropic said so on May 11, 2026, contrasting it with the Claude Platform on AWS. On this path AWS remains the data processor and the service runs inside the AWS boundary. It is Claude on Amazon Bedrock.